**Three feature requests, three delivery methods for Claude Managed Agents events**

A team running Claude Managed Agents sessions received three requests in one week. Each one matched a different way of receiving session events.

*"Show the agent's output in our chat window as it happens."* Real-time delivery calls for the Server-Sent Events stream at `GET /v1/sessions/{id}/events/stream`. The team planned for a long-lived connection, which the server keeps alive with periodic heartbeats.

*"Add a button that loads everything recorded for a session so far."* The paginated list at `GET /v1/sessions/{id}/events` fits here. It answers at once with the events that exist and never waits for new ones. The `limit` parameter defaults to 1000, and `page` moves through the results. One engineer's first attempt received headers and then nothing more. Two causes are likely for that symptom: the request went to the `/events/stream` URL by mistake, or the server stalled. He found the extra `/stream` in his path. A hang on the correct URL would have been something to report, with no client setting to blame.

*"Tell our ticketing service when a session changes state."* Webhooks reverse the direction of the call. Anthropic sends a POST to an HTTPS endpoint that the team registers in the Console, and the request is HMAC-signed. Deliveries cover session state transitions. The payload is thin and holds IDs only, so the ticketing service cannot read the agent's reply out of it. When a ticket needs event content, the service fetches it from the paginated list.